**Q: I've quoted jobs for years, and parts in a single package often have their own due dates. Am I right that Claude for Manufacturing allows for that without splitting the request?**

Yes. According to the plugin's customer-inquiry-intake skill, it is normal for different parts in one request for quotation (RFQ) package to carry different delivery dates, different quantities and different certifications. The skill says its contract holds dates per line for exactly this reason. A package with mixed dates therefore stays a single inquiry, with each part as a line item that has its own date. The skill rules out breaking a multi-attachment RFQ into several inquiries.